**Where the cut-off block goes when the SDK stops resuming**

Reading the first item of `content` can fail on a turn that the Claude SDK was resuming automatically, because `content` may hold nothing. The SDK gives the turn back unfinished once it hits the developer's limit or has no token to continue with. For the Resumable Messages beta (header `resumption-2026-10-08`), a block that Claude hadn't completed by then is found in `incomplete_content`.